**I spent a while making my skill's script print a nicely aligned table. Is that the best output for an agent, or should I use something else?**

Prefer a structured format: JSON, CSV or TSV. For scripts bundled in an Agent Skill, these beat free-form text and whitespace-aligned tables, which are hard to parse programmatically. Compare the aligned version:

```
NAME          STATUS    CREATED
my-service    running   2025-01-15
```

with the same record in JSON:

```
{"name": "my-service", "status": "running", "created": "2025-01-15"}
```

The JSON line has unambiguous field boundaries. Structured output can be consumed both by the agent and by standard tools such as `jq`, `cut` and `awk`, so the script becomes composable in pipelines.